A colleague told Marisol that their Anthropic organization once had a token issuer set up for an old build system. She is writing up the history of the team's setup, but the issuer does not appear when she lists what the organization has.

If the issuer was archived, its absence is expected. List Federation Issuers in the Claude API (`GET /v1/organizations/federation_issuers`, a beta organization endpoint) leaves out archived issuers by default. The optional boolean query parameter `include_archived` defaults to false, and setting it to true brings archived issuers into the results.

```bash
curl "https://api.anthropic.com/v1/organizations/federation_issuers?include_archived=true" \
    -H 'anthropic-version: 2026-10-21' \
    -H "Authorization: Bearer $ANTHROPIC_API_KEY"
```

The bearer value has to be an OAuth access token with the `org:admin` scope. An Admin API key is not accepted, whatever the variable is called.